Five short instructions describe how people should act while taking part in Anthropic's Rust SDK project: show empathy toward other community members, focus on what is best for the community and the project, accept constructive criticism gracefully, respect differing viewpoints and experiences, and use welcoming and inclusive language. Together they make up the "Expected behavior" list in the Code of Conduct for the Anthropic SDK for Rust, found in the anthropics/anthropic-sdk-rust repository on GitHub.